**Why the embedding is `X_scANVI` or `X_scVI`**

An embedding named `X_scANVI` means cell type labels were used: a 200-epoch-maximum scVI run came first, then scANVI was built with `SCANVI.from_scvi_model(..., unlabeled_category="Unknown")` and trained for at most 50 epochs. One named `X_scVI` means only the unsupervised scVI model ran, again capped at 200 epochs. The label path is taken only when `labels_key` is supplied and exists as a column of `adata.obs`. This branch belongs to `integrate_datasets` in the scvi-tools skill of Anthropic's bio-research plugin.

```python
if labels_key and labels_key in adata.obs.columns:
```